The context, plan and implement workflow in Claude Code can be run as three prompts. To add a document conversion tool to an existing project:

```
> Read the math.py and document.py files
> Plan to implement document_path_to_markdown tool:
1. Create a function that:
- Takes a file path parameter
- Validates the file exists
- Determines file type from extension
- Reads binary data from file
- Leverages existing binary_document_to_markdown function
- Returns markdown string
2. Add appropriate documentation
3. Register the tool with MCP server
4. Add tests
> Implement the plan
```

After the final prompt, Claude creates the function, updates the necessary files, writes tests and runs the test suite to verify that everything works.